The `agent` field on `POST /v1/sessions` tells Claude Managed Agents (beta `managed-agents-2026-04-01`) which existing agent a session uses. It accepts a plain ID string, and it also accepts an object with `type`, `id` and `version`. Both bodies below refer to the agent `agent_abc123`, and the second also states version 1.

String form:

```json
{ "agent": "agent_abc123", "environment_id": "env_abc123" }
```

Object form:

```json
{
  "agent": { "type": "agent", "id": "agent_abc123", "version": 1 },
  "environment_id": "env_abc123"
}
```